Writers on a serialized-fiction app request whole story arcs, and the backend's Java code glues several shorter generations together to reach the length. Nobody needs the text immediately, so the work already runs through the Message Batches API, which handles Messages API requests asynchronously.

For batch requests, the Claude Java SDK can allow `max_tokens` (the response length limit) up to 300,000 when the exact string `output-300k-2026-03-24` is passed to `.addBeta(...)`. This is a beta, and it applies to supported models only; Claude Opus 5.6 and Claude Sonnet 5.6 are excluded.

```java
import com.anthropic.models.beta.messages.batches.BatchCreateParams;

BetaMessageBatch batch = client.beta().messages().batches().create(BatchCreateParams.builder()
    .addBeta("output-300k-2026-03-24")
    .addRequest(BatchCreateParams.Request.builder()
        .customId("arc-17")
        .params(BatchCreateParams.Request.Params.builder()
            .model(supportedModelId)
            .maxTokens(300000L)
            .addUserMessage("Write the full harbor-town story arc")
            .build())
        .build())
    .build());
```

The variable `supportedModelId` must hold a model that supports the beta.